**Q: Quick check: does App Attest care which host my Swift app sends its Claude requests to?**

It does. App Attest authentication is available only when the app's requests go to the Claude API at `api.anthropic.com`. If your iOS or macOS app is pointed at any other host, App Attest is not an authentication option for that traffic.

The feature is built for calls made directly from the device: an installation proves through Apple's App Attest service that it is a genuine, unmodified build, and Anthropic issues it a short-lived access token billed to your workspace. Apps use it through the Claude for Foundation Models Swift package, currently a beta that requires the OS 27 betas.